An auction site shows its bidding assistant's progress live, and the backend sits on a small PostgreSQL plan. The developer has two questions: how many connections can each server take, and how stale can the live feed get when several servers share the work?

Two settings on a self-hosted Claude Managed Agents server answer them, both only with `store.backend: postgres`. `store.pool_max_conns` limits the connections that one server's pool opens. It defaults to `24` and can't go below `4`. `store.event_poll_interval`, `25ms` by default, is how often each server asks the database for the newest events in the sessions its clients are streaming. An event recorded by a different server waits about that long at most before it reaches the stream.

```yaml
store:
  pool_max_conns: 10
  event_poll_interval: 50ms
```

Here each pool stops at 10 connections, and cross-server events lag by roughly 50 milliseconds at worst.